**Giving a duration in minutes that comes from a measurement**

Before a full eval of a Claude app starts, the person approving it should hear about how many minutes it will take. That figure must never be a guess. Time the pilot (the small first run) from start to finish, then multiply by the ratio of total cases to pilot cases. With 8 pilot cases finishing in 2 minutes and 200 cases in total, the result is 50 minutes. This is the wall-clock estimate, `(pilot wall-clock) × (N cases / M pilot cases)`.